A developer joining a team that builds a recipe planning app inherits a wiki full of links to docs.claude.com. Clicking one lands on a different address, and she wonders whether the wiki points to an abandoned site and where the Claude reference material now lives.

Anthropic launched a new documentation platform on November 19, 2025, at platform.claude.com/docs. The documentation for Claude Platform sits there side by side with the Claude Console, which gives developers one unified place to work. The previous site, docs.claude.com, redirects to the new location, which explains the address change she saw in her browser. When she updates the recipe team's wiki, the address to write down is https://platform.claude.com/docs.